**Q: I know only part of a clinic's name and its location. I believe the NPI connector can handle a partial name and also leave out individual providers. Is that accurate?**

Yes, `npi_search_providers` covers both needs. This tool in the NPI MCP connector searches providers by name, location, specialty or organization, and it supports wildcards, which suits a partial name. It can also filter by provider type: NPI-1 means an individual and NPI-2 means an organization, so a clinic search would use NPI-2. When the 10-digit NPI number is already known, `npi_lookup_provider` retrieves that provider directly. Anthropic lists both tools in the Healthcare MCP Tool Reference of the Prior Authorization Review Skill, in the anthropics/healthcare repository.